**Traceability and completeness in a financial data pack**

A data pack is a standardized Excel workbook that presents a company's financial data for investment committee review. In Anthropic's financial-services GitHub repository, the investment-banking plugin includes a skill named datapack-builder for building these workbooks. The skill directs Claude to work through a final delivery checklist before a data pack is delivered. That checklist spans structure, data accuracy, year and number formatting, professional formatting standards, content completeness, documentation and final output.

Under data accuracy, every number must trace back to a document, a URL or a data server. Calculations have to be formulas, with no calculated value typed in as a hardcoded figure. Subtotals and totals are verified, the balance sheet must satisfy Assets = Liabilities + Equity, and no cell may show a #REF!, #VALUE! or #DIV/0! error.

The documentation items extend traceability to the level of the cell. Each data cell is cited with comments and links that give document page numbers, URLs or data source references. Any limitations in the data are noted.

Content completeness concerns what the workbook holds. It requires complete financial statements (IS, BS and CF, meaning income statement, balance sheet and cash flow) and comprehensive operating metrics. It also asks for an executive summary that is clear, concise and impactful, compelling investment highlights, and market analysis that supplies context.

Two subjects appear under both content completeness and documentation. Normalization adjustments must be documented under the first and explained under the second. Assumptions must be clearly stated under the first and documented with rationale under the second.